The editor keeps underlining an import in a food-truck locator's TypeScript code. The developer assumed that both tool-definition helpers sat in one module alongside the client.

They live in different places. For the beta tool runner in Anthropic's TypeScript SDK, which runs tools when Claude calls them, the client, the Zod helper, and the JSON Schema helper each have their own path:

```typescript
import Anthropic from "@anthropic-ai/sdk";

// Zod-based tools
import { betaZodTool } from "@anthropic-ai/sdk/helpers/beta/zod";
import { z } from "zod";

// JSON Schema-based tools
import { betaTool } from "@anthropic-ai/sdk/helpers/beta/json-schema";
```

`betaZodTool` is used together with `z` from `zod` and needs Zod 3.25.0 or higher. `betaTool` needs no Zod import, but Claude's input to such a tool isn't validated at runtime, so checks go inside `run` when they're needed.